A macOS user who wants Claude to create a presentation, manage its slides or edit its content in Microsoft PowerPoint can find an extension for that purpose in the Claude marketplace. With it added, Claude interacts with the PowerPoint application on macOS across those three areas of work. The marketplace lists this extension under the name PowerPoint (By Anthropic), with an "Add to Claude" link.